**Do I have to use Claude to follow AI Fluency for students? I already use a different chatbot.**

No, any chatbot will work. The Claude Academy course AI Fluency for students recommends that learners have access to an AI chat tool so that they can get hands-on practice, but it doesn't tie that recommendation to one product. The examples in the course use Claude.ai, so that is the tool you will see in them, and you can do your own practice in the chatbot you already have.